What happens if a Python program sends a Claude API request, never configures a timeout, and the request does not finish? The Anthropic Python SDK gives up on it after 10 minutes, which is its default limit. The SDK retries a request that timed out as many times as its `max_retries` setting allows. Code that wants to handle this particular failure looks for the exception that the SDK raises on timeout, `anthropic.APITimeoutError`.